A new hire finds that he has been given access to a Plugin and asks Dana at the IT help desk who granted it, because he has questions for that person. Dana pulls the Plugin's shares from the Claude API:

```
GET /v1/organizations/plugins/{plugin_id}/shares
```

Each share is represented by a `PluginShare` object, which stands for one share given on a member-owned Plugin. To learn who gave it, Dana looks at the Plugin itself: the Plugin's `owner` is the member who gave the share. This follows from how the object is defined, since a `PluginShare` is a share given by the owner of a member-owned Plugin. It holds whether the share went to every member of the organization, to an RBAC Group, or to one member. Dana sends the new hire to the Plugin's `owner`.